The Server-side fallback requests reference for the Claude API covers more than the `fallbacks` field in isolation. Besides the field's rules and the way each attempt's settings resolve, it describes how `fallbacks` works together with other features. Server-side fallback here means that another model takes over a refused request, as requested through that field. A request that sets `fallbacks` alongside another Claude Platform feature therefore has documented behavior that can be looked up.